**The three gateway keys for a developer login**

`forceLoginMethod`, `forceLoginGatewayUrl`, and `parentSettingsBehavior` are the keys that prepare a developer machine to sign in to Claude apps gateway, the self-hosted gateway for Claude Code. They go in the machine's managed settings file, with `forceLoginGatewayUrl` set to the gateway's `public_url` value:

```json
{
  "forceLoginMethod": "gateway",
  "forceLoginGatewayUrl": "https://claude-gateway.internal.example.com",
  "parentSettingsBehavior": "merge"
}
```

The developer then runs `/login` in a Claude Code session, presses Enter on the **Cloud gateway** screen, and completes the browser sign-in. The developer machine needs Claude Code v2.1.195 or later.